**In anthropic-sdk-python, I assume a core file like `_base_client.py` is purely generated, so I can tell who owns code from its path. Correct?**

That assumption is mistaken. The directories `src/anthropic/lib/`, `examples/` and `tests/lib/` are hand-written, and the repository's CLAUDE.md describes everything else as coming from the generator with custom code mixed in. Hand-written methods, imports and whole blocks sit inside many generated files, and that includes core modules such as `_client.py` and `_base_client.py`. Generated files also carry no marker comment that would announce them. As a result, a file's location doesn't tell a contributor whether a particular line belongs to the generator or to a person.